Sofia's GKE cluster runs a monitoring agent on every machine, and it answers on a port without asking for a login. She assumes her network rules keep agent pods away from it.

They cannot. A Claude Managed Agents sandbox must not be able to connect to the ports its node listens on, and NetworkPolicy is unable to enforce that. On those ports a sandbox finds the kubelet, which asks for credentials, and sshd. Above all it finds any node agent that a DaemonSet places on the pool. DaemonSets usually tolerate the sandbox pool's taint, and many such agents listen without authentication.

On GKE the nodes' boot is not Sofia's to control, and Dataplane V2 leaves every node's ports reachable. Her option is placement: keep DaemonSets whose agents listen without authentication off the cluster, or off the sandbox pool.